**Q: What's the npm or pip package name for the Claude Agent SDK's Redis session store? I can't find it.**

No such package exists. The reference `SessionStore` adapters for S3, Redis and Postgres are example code in the SDK repositories and aren't published as packages. You bring one into your project in three steps:

1. Copy the adapter whose storage type is nearest to your backend, from `examples/session-stores/` in `anthropics/claude-agent-sdk-typescript` or `examples/session_stores/` in `anthropics/claude-agent-sdk-python`.
2. Install the client library for your backend.
3. Adapt the copied code to fit.

Afterward you import it from a local path. A copied TypeScript S3 adapter, for instance, is imported like this:

```typescript
import { S3SessionStore } from "./S3SessionStore";
```